**Worked example: rolling back Code Review Helper**

An administrator at a Claude Enterprise organization wants members to stop receiving the current version of an organization-owned Plugin, `code-review-helper` (ID `plugin_01JyHfbRkZvD1gW7oTqXc3Ne`), and to get an earlier stored version instead. The Update Plugin endpoint of the Claude Plugins API handles this without creating a version. She accepts the trade-off first: the call pins the served version, and the pin cannot currently be lifted through the API or in claude.ai.

Using an Admin API key with the `write:plugins` scope, she sends `POST /v1/organizations/plugins/plugin_01JyHfbRkZvD1gW7oTqXc3Ne` with the earlier version in the body:

```json
{"served_version_id": "pluginver_01K9wPcHd4Rm2Tx8Vq6Ln3Sb"}
```

The response is HTTP 200 with the Plugin object, shown here in part:

```json
{
  "id": "plugin_01JyHfbRkZvD1gW7oTqXc3Ne",
  "display_name": "Code Review Helper",
  "latest_version_id": "pluginver_01KaZmQpRsTuVwXyZ2b4c6d8",
  "name": "code-review-helper",
  "owner": {
    "type": "organization"
  },
  "served_version_id": "pluginver_01K9wPcHd4Rm2Tx8Vq6Ln3Sb",
  "served_version_pinned": true,
  "type": "plugin"
}
```

`served_version_id` now differs from `latest_version_id`, and `served_version_pinned` is `true`. The full object also carries fields such as `components`, `content_scan` and `marketplace_id`.

A week later the team uploads a fix through the Plugins API. The upload is stored, but it does not change what members are served. To release it, she calls Update Plugin again and passes the fix's `pluginver_` ID as `served_version_id`. A version from claude.ai, unlike an API upload, might still change what is served.